**HTTP-Native Transport Unification and Hardening (MCP roadmap)**

HTTP-Native Transport Unification and Hardening is the second priority area of the Model Context Protocol (MCP) roadmap, as updated on 2026-11-16. Core Maintainers Kurtis Van Gent and Nick Cooper are responsible for it. The area aims for one transport model, with standard HTTP practice on top of it. Its deliverables for the roadmap period are HTTP over stdio and caching, both assigned to the Transports Working Group, and both reflect current thinking without a firm commitment.